Routine dependency updates were the only change in last night's release of a museum audio-guide script generator, yet its calls to Claude Opus 4.6 on Amazon Bedrock now come back with a 400 error. Credentials, prompts and the model ID `global.anthropic.claude-opus-4-6-v1` are all untouched.

The updated Anthropic SDK is the first thing to check. Its latest version sends API version `2026-10-21` by default, and that default also applies to requests that go through Amazon Bedrock. On Bedrock's `bedrock-runtime` endpoint, Claude models numbered 4.6 or lower don't support `2026-10-21`, so a request to one of them that carries this version can return a 400.

Claude Opus 4.6 is in that group. The developer returns the SDK to the version that the generator used before the update and pins it at the place where it is installed.